**For an Edit step in Replay Theater, am I looking at a diff of the whole file, with line numbers so I can jump to the spot?**

No on both counts. When Claude uses Claude Code's Edit tool, the call carries two strings: `old_string`, the text before, and `new_string`, the text after. The Replay Theater mod, from Anthropic's claude-code-playground repository, compares those two values and draws that comparison as the step's diff. The rest of the file isn't part of it.

The file's line numbers aren't displayed either. The pane tells you the file, the tool and a count of added and removed lines, but not which line of the file the edit begins on.